To catch mistakes before upload, a developer on a fitness coaching app is writing a lint step for the instruction bundles that trainers submit. The first submission is named `Claude Workout_Plans` and has a blank summary field, and she needs the actual rules to enforce.

These bundles are custom Agent Skills for the Claude API, and each has a `SKILL.md` file whose YAML frontmatter must meet fixed requirements:

- `name`: at most 64 characters, only lowercase letters, numbers and hyphens, no XML tags, and neither reserved word, `anthropic` or `claude`.
- `description`: non-empty, at most 1,024 characters, and no XML tags.

The trainer's name fails for its capitals, space, underscore and reserved word, and the empty description fails too. A valid pair of fields:

```yaml
name: workout-plans
description: Builds weekly workout plans from a client's goals and equipment.
```

A friendlier label can go in the optional `display_name`, up to 255 characters.